Priya runs product for a small invoicing app, and trial users keep dropping off during sign-up. Before her next planning meeting she wants to know how two rival products welcome new users and where hers falls short.

The product-management plugin in Anthropic's knowledge-work-plugins repository has a command for this, `/competitive-brief`. In the README's example workflow, Claude opens by asking what to analyze, then researches and writes:

```
You: /competitive-brief
Claude: Which competitor(s) or feature area do you want to analyze?
You: Compare our onboarding flow to [competitor A] and [competitor B]
```

Claude then researches how those competitors approach onboarding. It generates a brief containing three things: a feature comparison, strengths and weaknesses, and strategic implications. Priya would replace the two bracketed names with her rivals and take the resulting brief into the meeting.